**Claude Opus 4.5 on Anthropic-operated and partner-operated platforms**

Claude Opus 4.5 (`claude-opus-4-5-20251101`) carries deprecated status on the platforms that Anthropic operates. That status describes Anthropic-operated platforms only, because partner-operated platforms decide their own retirement schedules. Code that pairs the `effort` parameter with `budget_tokens`, the thinking token budget, on Claude Opus 4.5 therefore depends on a deprecated model when it runs on an Anthropic-operated platform. Anthropic publishes the retirement date and the recommended replacement in its model deprecations listing.